**Migration note: what happens to data retention terms when a Claude workload moves from Amazon Bedrock to Claude Platform on AWS**

Both Amazon Bedrock and Claude Platform on AWS let a team use Claude through AWS, but a move from one to the other changes which company's retention rules apply.

*Before the move, on Amazon Bedrock.* The cloud provider is the data processor. Questions about how long prompts and outputs are kept, and which compliance controls exist, are answered by Bedrock's own data retention and compliance policies.

*After the move, on Claude Platform on AWS.* Anthropic is the data processor, and data is retained under the policy of the first-party Claude API (`api.anthropic.com`). That policy isn't particular to AWS: Claude Models on Google Cloud (Anthropic managed) uses it as well. HIPAA readiness is available on Claude Platform on AWS, and so is zero data retention (ZDR), the arrangement under which customer prompts and responses are not stored at rest after the API response is returned, except where needed to comply with law or combat misuse.

*What to update during the migration:*

1. Change internal references to the governing policy. Links to Bedrock's retention terms no longer describe the workload, and Anthropic's Claude API policy does.
2. Treat ZDR as something to ask for. On Claude Platform on AWS it is available on request.
3. Send that request to the right place. A Claude Platform on AWS customer contacts its Anthropic account representative to have ZDR enabled. The route for customers on the first-party Claude API is different: they contact the Anthropic sales team at claude.com/contact-sales.

For a move in the opposite direction, reverse the first step, because a workload on Amazon Bedrock falls under the cloud provider's policies and its equivalent controls.